**Before configuring any provider: getting access**

Planning to point agents at Amazon Bedrock, Claude Models on Google Cloud (Google managed), or Microsoft Foundry from a server that you operate starts with access to self-hosted Claude Managed Agents. Members of a Claude Console organization that already has it can sign in and switch to that organization. Otherwise, access has to be requested, and the request goes to your Anthropic account team.